**Q: When @Claude gets something wrong in Slack, I usually abandon the thread and ask again somewhere else. I've assumed there's no point in telling it about the mistake. Is that the right habit?**

Telling it is useful. When Claude Tag gives a wrong answer in Slack, reply in the same thread, say that the answer is wrong, and include the correct answer. Correcting it there is also how you steer Claude's next attempt. For example, if Claude reported 12 open tickets and you know there are 19, reply with "That's wrong, there are 19 open tickets." Since the most common wrong answer in Slack is an incomplete one, you can also ask it to show the query it ran.